**Our team's Claude plugins sync from a repository. For a quick fix, can I skip the repo and upload a version straight through the API?**

No. A Plugin that is synchronized from a repository gets its versions from that repository, so the fix has to go there.

Create Plugin Version (`POST /v1/organizations/plugins/{plugin_id}/versions`), the Plugins API endpoint for Claude Enterprise organizations, takes uploads only for a Plugin in a `manual` marketplace. Before scripting uploads, check which kind each Plugin is: those in a `manual` marketplace can be updated by posting files to this endpoint, while synchronized ones are updated through their repository.